**Q: How does Claude decide which linked app to bring up when I ask for something?**

It works from what you have told it. With the connector expansion of April 23, 2026, Anthropic changed how connectors, the outside apps linked to Claude, show up in conversations in the Claude apps. As Anthropic described it, Claude now suggests the right app for the task at hand. Its examples were finding a reservation, adding to a grocery cart and identifying a flight. The suggestion draws on three things from the user: stated preferences, context and the conversation itself.